**Our committed settings are ignored when I start in a subfolder**

*We committed `.claude/settings.json` at the top of our repo. I ran Claude Code from a package folder further down and none of it applied. Doesn't it find the repo root automatically?*

Not for this file. Claude Code loads the shared `.claude/settings.json` from the session's primary working directory. To use the copy committed at the repository root, launch Claude Code from the repository root.

The confusion is understandable, since the personal `.claude/settings.local.json` behaves differently: in a git repository, Claude Code usually keeps that one at the root even if you start in a subdirectory. The shared team file follows the working directory instead.